Two automated jobs run each morning at a flower-delivery service on Claude Enterprise: Cowork summarizes supplier notes, and Claude Code tidies a repository. Both are scheduled tasks in the cloud, yet the developer's status page, fed by the Compliance API, finds only the first.

The product determines the outcome:

- **Cowork:** each run shows up through the remote session endpoints, which return cloud sessions. The session has the same owner as the task, and its `scheduled_task_id` field names the task whose run started it, so the page can group runs by that field.
- **Claude Code:** each run of a cloud scheduled task is a Claude Code cloud session, which the session endpoints usually don't return. They can return a run that belongs to a project in the new projects experience (beta coverage); the `project_ids[]` filter is relevant for that case.